**We run Jamf for Macs and Intune for Windows. Can Claude Code policy ride on those?**

It can, and MDM or OS-level policy is the mechanism meant for organizations that already manage devices with MDM or Group Policy. You deliver Claude Code managed settings, your organization's enforced values, as a configuration profile on macOS or as an `HKLM` registry value on Windows. Jamf, Intune, Group Policy, or a similar tool does the delivery.

Claude Code reads the policy at startup and checks it for changes every 30 minutes. The policy keys are the same ones used in `settings.json`, except for a few keys tied to particular sources.